The finance lead at a real-estate listings startup worries about the token bill. Their Claude Fable 5.1 coding agent adds the same batching reminder after every round of tool results, and a long session ends up holding dozens of copies. She assumes the company pays for all of them on each request.

It does not, provided the reminders are turn-scoped system messages: `role: "system"` entries with `clear_at: "next_user_message"`, a beta feature enabled by the header `mid-conversation-system-clear-at-2026-08-21`. As soon as a later user message exists, the Claude API clears the earlier copies, leaving only the newest for the model to read. The cleared entries remain in the `messages` array, yet the model cannot see them and they add no input tokens. The team should leave them unchanged, because deleting or rewriting them invalidates the thinking blocks that came afterward.